**Which credential do I hand to the script that pulls Access Transparency events?**

Give it a key that can read the Compliance API Activity Feed. Two kinds work: a Compliance Access Key or an Admin API key, as long as the key has that read access. The sequence is:

1. Set up the Compliance API for your organization.
2. Create the Compliance Access Key or Admin API key.
3. Read `anthropic_access` events from the Activity Feed. Each one records someone at Anthropic viewing your data.

Claude Platform on AWS is the exception. There you don't use a Compliance API key, and you sign each request with your AWS credentials instead.